**Deciding where a Claude Code session runs in Desktop**

Claude can work on your own computer, on Anthropic-managed infrastructure, on a remote machine reached over SSH, or inside a WSL 2 distribution if you use Windows. The Code tab of Claude Desktop names these four choices Local, Cloud, SSH and WSL. The setting that holds the choice is the session's environment. Whichever one you select at the start of a session fixes both the place of execution and the way you connect.